**Q: We're rewriting a Python tool in Go. The old code checks `block.type == "text"` on Claude's reply. What's the Go equivalent?**

A type assertion takes the place of that comparison. In the Anthropic Go SDK (`github.com/anthropics/anthropic-sdk-go/v2`), `message.Content` holds the reply's content blocks. For each one, call `AsAny()` and assert the result to `anthropic.TextBlock` with the two-value form. If `ok` is true, you have a text block, and Claude's words are in `textBlock.Text`.

```go
client := anthropic.NewClient()

message, err := client.Messages.New(context.Background(), anthropic.MessageNewParams{
	Model:     anthropic.ModelClaudeOpus5_6,
	MaxTokens: 1000,
	Messages: []anthropic.MessageParam{
		anthropic.NewUserMessage(anthropic.NewTextBlock("What is a goroutine?")),
	},
})
if err != nil {
	log.Fatal(err)
}

for _, block := range message.Content {
	if textBlock, ok := block.AsAny().(anthropic.TextBlock); ok {
		fmt.Println(textBlock.Text)
	}
}
```

The assertion applies to what `block.AsAny()` returns, so keep that call in the expression.